Defeating a contractual limitation of liability and supporting punitive damages are two purposes for which one tort theory is often relevant. Its baseline calls for "an extreme departure from the standard of care," together with a duty of care, actual and proximate cause, and damages, although jurisdictions define it in meaningfully different ways. The claim-chart skill in the Litigation Counsel plugin of Anthropic's claude-for-legal repository files this four-element list under gross negligence / recklessness.